On a two-person team running an online bookshop, Hana handles releases. She usually pushes to production, glances at the home page and goes back to other work. After a slow page went unnoticed, she wants to know the proper order of steps and how long to keep watching.

The Deploy section in the template of the `/deploy-checklist` skill, from Anthropic's Engineering plugin, sets out five steps:

```markdown
### Deploy
- [ ] Deploy to staging and verify
- [ ] Run smoke tests
- [ ] Deploy to production (canary if available)
- [ ] Monitor error rates and latency for 15 min
- [ ] Verify key user flows
```

Staging and smoke tests come before production. A canary, meaning a limited first rollout, is used if one is available. The watch on error rates and latency lasts 15 minutes, and Hana finishes by checking key user flows, which for her shop include checkout.